**Our API key belongs to a team workspace, not the Default one. What link should my Rust program log so colleagues can open a Managed Agents session's trace?**

The trace of a Claude Managed Agents session is at this address:

`https://platform.claude.com/workspaces/default/agents/sessions/{session_id}`

The `default` segment holds only when the API key is in the Default workspace. Yours isn't, so put your workspace ID in its place. With the Anthropic Rust SDK, the session ID is `session.id` on the value returned by the beta `create` call:

```rust
let session = client.beta().sessions().create(params).await?;
println!(
    "Trace: https://platform.claude.com/workspaces/{}/agents/sessions/{}",
    workspace_id, session.id
);
```

Here `workspace_id` is your own variable holding that ID. For a key in the Default workspace, the literal `default` stays.